A custom Agent Skill, your own package of instructions and optional scripts built around a `SKILL.md` file, has a different installation path in each product. On the Claude API you create and upload it through the Skills API, the `/v1/skills` endpoints. On claude.ai you upload it as a zip file, which is open to Pro, Max, Ultra, Team and Enterprise plans with code execution enabled. In Claude Code it is a directory on the filesystem, and no API upload takes place.